**Q: I told the Legal Builder Hub earlier in the chat that I wanted a skill. My understanding is that it will still ask me to confirm before it saves any files. Correct?**

Correct. The installer in Anthropic's Legal Builder Hub plugin (claude-for-legal repository) is designed to write nothing to disk without a fresh typed `yes`, and approval is not inferred from earlier messages, so what you said before does not count. For defense in depth, the installer also recommends running the fetch and analysis of the community skill in a read-only subagent. Set up that way, Write capabilities become available only after you have approved the install.